**One version header across four ways to retrieve a skill**

The header `anthropic-version: 2026-10-21` stays the same in every example of a skill lookup, while the credentials change. The Claude API example at `api.anthropic.com` sends an API key as a bearer token. Claude Platform on AWS signs with SigV4, Google Cloud (Anthropic managed) sends a gcloud access token as a bearer token, and Microsoft Foundry uses an `api-key` header. Those four platforms are the ones with example requests for the beta Get Skill endpoint, `GET /v1/skills/{skill_id}`.